**After years of shell-scripting everything, I'd like a script, or Claude Code, to drive the `ant` CLI for the Claude API. Will that work, and what about confirmation prompts?**

It works. The `ant` CLI can be used in scripts and automation, and you can use it from Claude Code as well.

For prompts, look at `ant apply` (CLI version 1.30.0 or later), which syncs API resources from files and asks you to approve its plan. With no terminal, it prints the plan and stops, so pass a flag:

```bash
ant apply --dry-run .   # print the plan only
ant apply --yes .       # apply without confirmation
```

Don't gate a script on the exit code of `--dry-run`: it exits 0 even when the plan is blocked. Keep the `.`, because a bare `ant apply --yes` skips newly added files.